**Q: I already ran `ant auth login` on my laptop. Will my Go program pick that up, or must I export a variable too?**

A profile created by `ant auth login` is one of the places the Claude API Go SDK draws credentials from. Build the client with no options and it resolves them from the environment:

```go
client := anthropic.NewClient()
```

Three sources are recognized: the `ANTHROPIC_API_KEY` environment variable, the `ANTHROPIC_AUTH_TOKEN` environment variable, or an `ant auth login` profile. They are alternatives, so your login profile can serve without an exported key. This no-argument form is also the preferred setup for local development, since it keeps the key out of your Go code.